**Q: I manage a whole book of bonds rather than single names. I believe the LSEG Financial Analytics Plugin has a portfolio-level review too. Have I got that right?**

You have. The `/review-fi-portfolio` command reviews a fixed income portfolio with pricing, cashflows and scenario analysis. The plugin's `fixed-income-portfolio` skill provides the domain knowledge, covering portfolio analytics, key rate duration, cashflow analysis and scenario testing. It is one of the eight workflows in this partner-built plugin in Anthropic's anthropics/financial-services repository, and like the others it orchestrates 4-5 LSEG analytics tools in one analysis.